# Questions about who can change what in Claude Tag

Claude Tag is Claude in Slack. On the Enterprise plan, an Owner can delegate many of its controls through the **Claude Tag Admin** permission, which makes someone a Claude Tag admin. Some actions stay with Owners.

**Can a Claude Tag admin switch Claude off in a single channel or workspace?**
Yes. Owners and Claude Tag admins, and nobody else, can change **Enable Claude Tag in this channel** and **Enable Claude Tag in this workspace**, each found at the top of that page's **General** tab.

**Can a channel member undo that by inviting Claude again?**
No. Claude stays unresponsive there despite the invitation. Mentioning it returns a disabled notice, although in a Slack Connect channel Claude posts no notice at all.

**Who may delete a bundle?**
A bundle holds credentials and belongs to the organization. Either an Owner or a Claude Tag admin can choose **Delete bundle** from the menu on its page. The exception is a bundle named by a channel rule, which only an Owner can delete.

**Who controls account linking by email domain?**
An Owner does, through **Restrict to your verified domains** in the **Access** group of the **Slack** page's **Advanced** tab. The toggle shows up on Enterprise plans for organizations that belong to a parent enterprise organization. Once it's on, sign-in is refused for a Slack user whose profile email isn't on one of the enterprise's verified domains, a list common to every organization under that enterprise.

**Does that choice reach beyond the Owner's own organization?**
It does. After any one organization turns it on, Slack users on a verified domain can't link a Claude account to any organization outside the enterprise.